**Retrospective: the fingerprint we missed on a stopped install**

*Background.* Our team runs a Claude Enterprise MCP tunnel, the link that carries Claude's requests from Anthropic to the proxy in our network. Compliance API alerts aren't enough by themselves, so we also check the tunnel's certificate authorities (CAs) after setup and on a schedule. The check lists the CA fingerprints in use, compares them with **Certificates** on the tunnel's page, and resolves any CA that nobody can account for.

*What happened.* The page showed two CAs and our list held one.

*Cause.* The engineer had printed the fingerprint of the running Helm install only. A second install of the tunnel sat stopped in the same cluster. The check has to cover every install, which includes stopped ones and any that share a cluster or a host. Printed with its own name and cluster context, the second install produced the missing fingerprint.

*Changes to our practice.*

- Each Helm install is addressed by its own name and cluster context. A Docker Compose install is addressed by its own deployment directory.
- An added host uses the CA of its first host, so we don't expect it to contribute a new fingerprint.

*Had the fingerprint stayed unmatched.* We would have brought in an Owner and followed the procedure called "Revoke an unused certificate". It begins by ruling out an old CA that some install still serves. A CA that remains unexplained after that check calls for the response to a compromised MCP tunnel as well, and this holds even when the Owner has already revoked the CA.